**My coding agent's SDK upgrade steps differ from the guide in Anthropic's repo. Who's right?**

*It's using the claude-api skill to move us to Python SDK 1.x, and one step doesn't match what I read on GitHub.*

Follow the repository. The claude-api skill bundles an upgrade file at `{lang}/claude-api/sdk-upgrade.md`, where `{lang}` stands for the programming language, and that file is the executable form of the SDK upgrade guide. Whenever it conflicts with the upgrade guide in the Anthropic SDK repository, the repository's guide takes precedence. For the Python SDK's move from 0.x to 1.x, the deciding text is `MIGRATION.md` at `https://github.com/anthropics/anthropic-sdk-python/blob/main/MIGRATION.md`, so have the agent apply the step as written there.